**Q: Our Claude Enterprise org uses customer-managed encryption keys. Does the normal audit log export still work for us?**

No. When an organization on an Enterprise plan uses customer-managed encryption keys, it can't export data with the "Export logs" button, which other Enterprise organizations typically reach through Organization settings > Data and Privacy. The restriction comes from the organization's use of those keys, so holding the Owner or Primary Owner role doesn't get around it.

You can still get at the events. Audit log events are available in the Compliance API, and that is the route to use in place of the button and its emailed download link.